Managed Agents supports fast mode through the agent's model object: setting `speed: "fast"` there turns the feature on. Fast mode is the Claude Platform option that provides up to 2.5x higher output tokens per second from supported models, such as Claude Opus 5.5, at premium pricing. The Messages API uses the same field name and value in another location, directly on the request. A developer working with both products therefore writes `speed: "fast"` on the model object for an agent and on the request for a Messages API call.